**Telemetry destination workspace operations in the Claude API (beta)**

List Telemetry Destination Workspaces, Add a Telemetry Destination Workspace and Remove a Telemetry Destination Workspace are three operations among the Claude API's beta organization endpoints. All three act on a telemetry destination's workspace list. The first returns the workspaces on that list with the newest entry first, the second puts one workspace on it, and the third takes one workspace off it.

```
GET    /v1/organizations/telemetry_destinations/{destination_id}/workspaces
POST   /v1/organizations/telemetry_destinations/{destination_id}/workspaces/{workspace_id}
DELETE /v1/organizations/telemetry_destinations/{destination_id}/workspaces/{workspace_id}
```